People who run Claude Code through Amazon Bedrock, Google Cloud's Agent Platform, or Microsoft Foundry configure their model provider with variables exported in the shell. Plugin eval runs take those variables from the launching shell, so the choice of shell matters. Make sure it exports the provider variables your regular sessions rely on, and then run `claude plugin eval` there to test the plugin.